**Q: Requests refused, Readiness shows "Raise the organization's spend cap". I own the org in Claude for Government. Where do I change it?**

You can't change it as an organization owner. Only a tenant administrator can change spend caps in Claude for Government.

The unfinished check means a tenant administrator set a spend cap on your organization that is too low to cover a request. As long as that is so, every request from a user on a self-managed seat tier is refused. The refusals end once the cap is either raised or cleared. Ask your tenant administrator to do one of those. They can clear steps that wait on them from the tenant Readiness page, where every organization's checklist appears together.